The table in a school secretary's generated PDF is hard to read, because the headings look like the data and no lines separate the cells. A ready set of styling values appears in the reportlab `TableStyle` example in the pdf skill's reference in Anthropic's anthropics/skills repository. The header row gets a grey background, whitesmoke text, the `'Helvetica-Bold'` font at size 14 and a bottom padding of 12. The body rows get a beige background. Every cell is centered and receives a black grid with the value 1. The color names come from `colors`, imported from `reportlab.lib`.

```python
from reportlab.platypus import Table, TableStyle
from reportlab.lib import colors

table = Table(data)
table.setStyle(TableStyle([
    ('BACKGROUND', (0, 0), (-1, 0), colors.grey),
    ('TEXTCOLOR', (0, 0), (-1, 0), colors.whitesmoke),
    ('ALIGN', (0, 0), (-1, -1), 'CENTER'),
    ('FONTNAME', (0, 0), (-1, 0), 'Helvetica-Bold'),
    ('FONTSIZE', (0, 0), (-1, 0), 14),
    ('BOTTOMPADDING', (0, 0), (-1, 0), 12),
    ('BACKGROUND', (0, 1), (-1, -1), colors.beige),
    ('GRID', (0, 0), (-1, -1), 1, colors.black)
]))
```